**Edited the manifest to `anthropic>=1,<2`. There's also a lockfile in the repo that I've never touched. Am I done?**

One step remains. A lockfile records the versions the project resolved, so after you change the requirement for the `anthropic` Python SDK to 1.x, it has to be regenerated. Use whichever tool already manages it in this project:

- uv: `uv lock`
- Poetry: `poetry lock`
- compiled requirements files: `pip-compile`
- Pipenv: `pipenv lock`

Files such as `uv.lock`, `poetry.lock` or `Pipfile` at the project root tell you which one applies. If you can't run the tool yourself, pass the exact command to someone who can. Keep in mind that 1.x needs Python 3.10+; on 3.9, `pip` keeps resolving the last 0.x release.